**Q: What happens in the claude-for-manufacturing consolidated dataset when there's no work center map, or when our ERP lumps setup and run time together?**

On the `routings` and `operation_actuals` tabs, `work_center` / `work_center_verbatim` is a required pair, handled like a join key although it is not one of the six join keys. The `cell` column is filled from the machine class to work center map in the Plant context; without a map it is null, and the report says so. For lumped time, `actual_setup_hours` and `actual_run_hours` are null wherever the originating system gives setup and run as one figure, and `confidence_reason` then states that the split is unknown.